A half-finished chat window sits in a branch called `test-ui`. Its author, who develops software for a tailoring and alterations business, started it only so he could talk to his fitting-appointment agent and see what happens during a conversation. He can abandon the branch. The Claude Console's builder for Claude Managed Agents, in beta on every model, includes an inline session runner that covers this job without code. After configuring the agent, he starts a test session directly, sends messages such as "Can I get trousers hemmed on Thursday?", and watches the session's event stream. All three steps happen on the page where he configured the agent, so he never has to leave it. When the agent later runs from his own code through the API, the `managed-agents-2026-04-01` beta header is required.